Telling an agent what kind of memories a store holds takes a short piece of free text, such as "Per-user preferences and project context." In Managed Agents on Amazon Bedrock (Claude API beta), sessions that attach the memory store show this text to the agent, so the agent is the reader to write for. The text can run to 1,024 characters and can also be omitted. It goes in the `description` parameter of `POST /anthropic/v1/memory_stores`.